The platforms that an approved Anthropic program can reach in a cloud depend on what the organization has proved it administers. Proof for an AWS account extends to Amazon Bedrock and Claude Platform on AWS. A Google Cloud project brings in Claude Models on Google Cloud in both its Anthropic managed and Google managed versions, and an Azure subscription brings in Claude in Microsoft Foundry. These three are the available types of linked cloud account in the Verification Portal. None of them makes a program work on a platform that doesn't offer it.